A youth soccer coach, Priyanka, has one parents' chat where her Claude Code assistant would be welcome and a dozen family chats where it would not. She needs to pick exactly one conversation.

The `groups` object in `~/.claude/channels/imessage/access.json` does that job for the iMessage plugin for Claude Code (anthropics/claude-plugins-official). It lists the group chats the assistant participates in, each keyed by its chat GUID, an identifier of the form `iMessage;+;chat…`. Every entry holds `requireMention` and `allowFrom`:

```jsonc
"groups": {
  "iMessage;+;chat123456789012345678": {
    "requireMention": true,
    "allowFrom": []
  }
},
```

An empty `groups` object means the assistant is DM-only, handling direct messages and no groups. Messages.app doesn't show GUIDs, so Priyanka gets hers from the `chat_id` field in `chat_messages` tool output, or from the server's stderr log when it drops a group message.